**Q: After deleting a skill or a message batch with the Anthropic C# SDK, I read `id` from the response, and my webhook handler reads `data.id`. Is that still the recommended way?**

Both are deprecated. Version 13.21.0 of the Anthropic C# SDK (2026-12-14) added ID fields named after the resource, such as `skill_id`, `message_batch_id` and `telemetry_destination_id`, to delete responses and deprecated their `id`. The same release added named IDs such as `session_id` to webhook event data and deprecated `data.id`.

The delete-response change spread in later releases: 13.23.0 (2026-12-18) applied it to Claude Tag delete responses, and 13.24.0 (2026-12-21) applied it to more delete responses. Switch to the resource-named field wherever a response offers one, for example `skill_id` after deleting a skill.